Claude users who want proprietary stock and financial data available within Claude can find a plugin for that purpose under the marketplace categories Finance, APIs and Finances. The data belongs to the company ORTEX, which built the plugin itself and lists it in the Claude marketplace under its own name, ORTEX. Short interest, meaning how heavily a stock is shorted, heads the data on offer.